**Q: Two things I want to automate on Claude Platform: seeing how close we run to our limits, and managing per-workspace caps. Possible?**

Both are supported uses of the Rate Limits API, part of the Claude Admin API.

For headroom, pull past usage from the Usage and Cost Analytics API and compare it with the configured limits that the Rate Limits API returns.

For workspaces, your provisioning automation can do two jobs. It can audit, checking that each workspace's overrides (limits stored on the workspace itself) match what the automation expects. It can also manage, setting and clearing each workspace's limits from code so that nobody has to edit them by hand in the Claude Console.